`ANTHROPIC_WEBHOOK_SIGNING_KEY` and `ANTHROPIC_ENVIRONMENT_KEY` are separate secrets with separate jobs in a webhook-triggered self-hosted worker for Claude Managed Agents (beta). The signing key, whose value starts with `whsec_`, serves to verify payloads arriving at your webhook endpoint. The environment key authenticates the worker itself. In the Python SDK, the environment key is the one that becomes the client's `auth_token`, and a handler host needs both exported.

```python
import os
import anthropic

environment_key = os.environ["ANTHROPIC_ENVIRONMENT_KEY"]
client = anthropic.AsyncAnthropic(
    auth_token=environment_key,
)
```